**A broken import and a rejected option in a TypeScript agent**

After a Claude TypeScript project moves to API version `2026-10-21`, an import from `@anthropic-ai/sdk/lib/tools/CompactionControl` points at a module that no longer exists, and the compiler may flag an unknown property in the arguments of `client.beta.messages.toolRunner`. Both symptoms come from the removal of client-side compaction. The flagged property is `compactionControl`, which had already quit working in v0.129.0 and threw an `AnthropicError` there. Drop the import and the option, then use server-side compaction, which summarizes inside the API.